**Leave room for a default case in permission logging**

An audit logger for Claude Managed Agents, a beta product, might match each tool call against a fixed list of policy names and reasons. That logger should still cope when a value falls outside its list. Two fields on `agent.tool_use`, `agent.mcp_tool_use` and `agent.custom_tool_use` events call for this tolerance. One is the `type` within `evaluation`, which identifies the policy behind the decision. The other is `reason_code`, the value that accompanies an `ask` or `deny` result under the `auto` policy.